**Already running an LLM or API gateway**

A company with a working LLM gateway or API gateway may wonder whether adopting Claude Code means replacing it. It doesn't, provided the gateway in place meets the company's needs: the company keeps that gateway and points Claude Code at it through configuration. Under that condition there is no need to switch to Claude apps gateway, the self-hosted gateway that Anthropic builds.